# How to Do the Expert Discernment Exercise with Claude

Expert Discernment is an exercise in Claude Academy's AI Fluency Framework Foundations course. It gives you practice in evaluating AI-generated content in a domain you know well, and it is meant to show how your own knowledge enhances your ability to assess AI outputs critically.

1. **Return to your area of expertise.** Recall the topic you discussed with Claude in Lesson 2, Exercise 2, "Explore something you love."
2. **Ask for multiple explanations.** Start a new conversation with Claude and request three different explanations or analyses of one specific aspect of that topic. Someone whose topic is cooking might ask for three analyses of fermentation techniques, and a history enthusiast for three perspectives on a specific event.
3. **Evaluate each one** with all three types of Discernment. Product Discernment judges the quality of the output, Process Discernment assesses how Claude approached the task, and Performance Discernment evaluates how Claude behaved during the interaction.
4. **Provide feedback and refine.** Identify the strongest explanation and tell Claude specifically why it is effective. Identify the weakest and give specific feedback on what makes it problematic. Then work with Claude on an improved version that addresses the issues you found.
5. **Reflect in the same chat.** Discuss with Claude what specific knowledge allowed you to spot strengths or weaknesses, how someone without your expertise might struggle to discern the quality of the explanations, and what the experience teaches about the relationship between domain knowledge and effective Discernment.